# Questions and answers about Claude Code accessibility options

Screen reader mode is Claude Code's opt-in plain-text interface for tools such as VoiceOver and NVDA. These questions cover overrides, remote use, and announcements.

**I use the flag, the variable, and the setting together. Which one applies?**
Claude Code ranks them in a fixed order. The `--ax-screen-reader` flag comes first, the `CLAUDE_AX_SCREEN_READER` environment variable second, and the `axScreenReader` setting last.

**How do I get the visual interface back?**
Undo the method you used. Leave the flag off at launch, unset the variable, or set `axScreenReader` to `false` in your user settings file. To override a setting of `true` without editing the file, set `CLAUDE_AX_SCREEN_READER` to `0`, which keeps the mode off.

**I configured my laptop, but the mode is off when I run Claude Code over SSH. Why?**
Set the variable or the setting on the remote machine, where Claude Code is running.

**Can I give my screen reader time to speak after I approve a plan?**
Yes, on Claude Code v2.1.288 or later. `CLAUDE_AX_ANNOUNCEMENT_HOLD_MS` is the number of milliseconds that screen updates stop after a plan approval in screen reader mode, so the new permission mode can be announced.

**I don't use screen reader mode. Can Claude Code make a sound when it needs me?**
Set `preferredNotifChannel` to `"terminal_bell"` in your settings. Outside screen reader mode, this produces a terminal bell when Claude is waiting on you:

```json
{
  "preferredNotifChannel": "terminal_bell"
}
```